**Setting product behavior for a whole organization in Claude for Government**

When an organization owner in Claude for Government wants one choice about product behavior to apply to all members of their organization, the work happens in a single place in the admin portal. Settings chosen there are organization-wide: they cover everyone in the organization. That place is the Config page at the organization level, and organization owners are the people it is intended for.